**If three of my Claude Managed Agents share a vault with one `wag` credential, won't the MCP server see them all as the same caller? I assumed I'd need a vault per agent.**

Sharing the vault doesn't merge their identities. A `wag` credential is what you create for workload authorization grants, the by-request Claude API beta that lets an agent call an OAuth-protected MCP server as itself. The credential says which server to call. It says nothing about which agent is calling.

The agent's identity travels in the grant, the short-lived JWT that Anthropic signs and exchanges for an access token. Each agent's grant carries that agent's own ID, and each agent receives its own access token. Your three agents can use one vault and still have three separate identities.